**Design note: moving claims adjudication from an interactive loop to the Claude Batch API**

*Constraint.* Batch API requests must be independent and single-shot. Our agent retrieves a record, reads the result and chooses its next call, so every turn depends on the last. Batching it means changing the shape of the task. This design follows the Claude Cookbook's cost-optimization guide (August 9, 2026).

*Data.* Application code fetches everything that the loop could have asked for and inlines it in one request per claim. Retrieval tools are dropped. Only terminal tools, the ones that record a decision, stay attached.

*Sequencing.* Retrieval calls used to impose the investigation order. Now the message does: standard-investigation records lead, and the closing instruction restates the procedure as a reading order.

```python
"The case file above is complete and there is no way to request more records. "
"Review the claim record, the policy, the claim history, and the fraud-indicator "
"score in that order, as the standard investigation requires, then decide per the "
"manual by calling exactly one terminal tool."
```

*Caching.* Automatic prompt caching amortizes a prefix within a single conversation only, so in the interactive loop each new claim rewrote the system-prompt manual on its first turn until an explicit `cache_control` breakpoint on the system block let later claims read it. The batch requests keep that breakpoint, though batch cache hits are best-effort.

*Submission.* The Anthropic Python SDK call is `client.messages.batches.create(requests=[...])`. Each entry carries a `custom_id`, for which the claim ID serves, and a `params` object with `model` and the other message parameters.

*Known result.* In the guide's two trials, batched Sonnet at medium effort scored 9/10 on 10 claims, at $0.0060 and $0.0194 per task.